A game developer named Tomasz keeps testing whether Claude Code has read his project notes by asking it, "What are our naming rules?" and judging the reply. It's guesswork, and he wants a direct answer.

Claude Code gives one through the `/context` command, which displays everything taking up the context window in the current session. The output is grouped by category: the system prompt, system tools, MCP tools, custom subagents along with the source each one loaded from, memory files, skills, and conversation messages.

Tomasz should type this in his session before trying anything else:

```
/context
```

It confirms whether his `CLAUDE.md` instruction file, his rules, or his skill descriptions are present at all. He can then follow up with a command dedicated to one category, such as `/memory` or `/skills`.